Structured output raises a question that free-form prose does not: did the response keep to the expected format? In an eval of a Claude app whose output is structured, the runner can log the answer for each case, apart from the grade for output quality. This per-case measurement sits on the same menu of side-channel metrics as cost, latency and tool-call count, and its name is format adherence.